**Anthropic organization credentials in a cloud user profile setup**

Anthropic organization credentials have one job when you use user profiles on Microsoft Foundry, Amazon Bedrock or Claude Models on Google Cloud (Google managed): managing the profiles. A user profile attributes Claude requests to an end customer, and on these three platforms it is created in an Anthropic organization on another platform, usually the Claude API. Requests to Claude don't switch to that organization's credentials. They continue to authenticate with the credentials of the cloud platform.